The Code with Claude Code of Conduct prohibits a range of objects at the 2026 conference beyond weapons and drugs. These include signs, banners, flags, handouts or materials intended for demonstration or distribution; adhesives such as glue; handcuffs, zip ties, chains or other restraints; megaphones, portable speakers, horns, whistles and other noise-making devices; drones; inflatable items such as balloons or beach balls; and clothing or items displaying offensive language or images. Bicycles, skateboards, skates and motorized recreational devices are prohibited as well, though accessibility mobility devices are permitted.